# Design note: why our billing-questions agent runs without dynamic workflows

**Context.** Our agent on Claude Managed Agents (beta) answers short billing questions and uses the `multiagent_20261001` type. That type offers dynamic workflows, in which the agent starts a workflow run to handle work with many pieces, such as hundreds of documents. Our workload has nothing of that shape, and we were asked to keep the agent's cost down.

**Decision.** We turn the feature off in writing:

```json
"workflows": {"type": "disabled"}
```

**Why silence was not enough.** On this type, omitting `workflows` at creation means enabled. The same is true when an agent is switched to the type without the field, and when either operation passes `workflows: null`. We write the setting out on every agent, including the ones where we want the default.

**Why off is right here.** Each agent that takes part in a run consumes tokens, so runs belong only to tasks that need them. A simple agent like ours should have workflows left off.

**How the decision survives updates.** Once disabled, the setting stays disabled through any later update that does not mention `workflows`. An update carrying `workflows: null` is different: it switches workflows back on. Our deployment script therefore drops the key when it has no value for it and never serializes it as null.

**If we revisit this.** Enabling the setting only makes runs possible. Should we add bulk invoice reconciliation later, the same change has to add a line to the `system` prompt that states when a run should begin. That line must carry a condition, such as a batch of hundreds of invoices, and must not tell the agent to start a run for every request.